When an agent running on Amazon Bedrock through Claude Managed Agents (beta) needs MCP tools, such as AWS's Web Search Tool, it gets them from Amazon Bedrock AgentCore Gateway. If the agent can't reach one of these tools, there are two controls to examine, since the gateway's authorization and the session's IAM role both govern access.